**Finding tag changes in the Activity Feed**

Changes made through the beta project tag endpoints of the Claude Admin API show up in the Compliance API Activity Feed, one activity per request that changes something. A gap is possible: when a request ends in a `503` error yet the change went through, the feed might lack an entry. To find tags set or removed, look for the `type` `claude_project_tags_updated`. An added value appears as `claude_project_tag_key_values_updated`.